`StructuredOutput` is a tool that Claude Code adds to a Claude Agent SDK session when structured outputs are requested, meaning `outputFormat` is set in TypeScript or `output_format` is set in Python. The developer never defines it. The agent calls `StructuredOutput` to return its answer in the shape of the supplied JSON Schema, and that call shows up in the message stream produced by `query()`.